**Personal connectors in a Claude Tag channel**

Personal connectors are the connectors on a user's own claude.ai account. They are not part of a shared Claude Tag channel session, which uses only the Claude Tag connectors an admin applied; those hold service-account credentials. When a task a user hands Claude needs something that only the user's connectors can reach, Claude can use one for that part of the work, and it asks the user before starting. That work runs with the user's permissions and is recorded under the user's name.